**Every feature getter in the Zoom Windows Meeting SDK is spelled `GetMeeting[Feature]Controller()`, so I can guess the names for UI, annotations, H.323 and phone. True?**

Not for those four, which all break that naming in the controller list of the Zoom plugin's architecture guide (Anthropic's knowledge-work-plugins repository). UI controls come from `GetUIController()` and annotations from `GetAnnotationController()`, neither of which has "Meeting" in its name. H.323 support comes from `GetH323Helper()`, which lacks "Meeting" and ends in "Helper". Phone dial-in comes from `GetMeetingPhoneHelper()`, which keeps "Meeting" but also ends in "Helper" where the others say "Controller".